The `model` key of `agent_with_overrides`, the session-creation form that changes an agent's configuration for one Claude Managed Agents session, is a full replacement for the agent's `model` object. Two settings stored there disappear unless the override repeats them. A missing `effort` puts the session at that model's default effort level. A missing `inference_geo` clears the agent's geo pin, and the session follows the workspace's default inference geo. This Python SDK call restates both, using variables that hold the chosen values:

```python
session = client.beta.sessions.create(
    agent={
        "type": "agent_with_overrides",
        "id": agent.id,
        "model": {
            "id": "claude-opus-5-6",
            "effort": effort_level,
            "inference_geo": geo,
        },
    },
    environment_id=environment_id,
)
```